**Telling the model that a tool call failed**

When a request to the weather service fails inside a Model Context Protocol (MCP) tool, the language model should be able to see the reason. An MCP server built with the Python SDK 2.4.0 or higher delivers that as a tool result flagged as an error, and the way to produce one is to raise `ToolError` with a message. The `get_alerts` tool in the MCP weather server does this when the alert data is missing, while treating zero alerts as an empty list rather than a failure:

```python
if not data or "features" not in data:
    raise ToolError(f"Unable to fetch alerts for {state_code}.")
```